**`AWS_REGION` for Bedrock clients in the `anthropic` Python SDK 1.x**

`AWS_REGION` is one way to give `AnthropicBedrock()` or `AsyncAnthropicBedrock()` the region that the `anthropic` Python SDK 1.x requires. The SDK checks `aws_region=` first, then `AWS_REGION` / `AWS_DEFAULT_REGION`, then the region configured for the boto3 session or `aws_profile`. With no region found, construction raises `ValueError`. A missing value should be set deliberately, never guessed; hardcoding `"us-east-1"` is correct only when that old implicit default was the region actually in use.

```python
client = AnthropicBedrock(aws_region=region)
```